Halfway through a long train ride with no connection, the author of a Java study-buddy chatbot wants Claude to keep notes through a memory feature and cannot recall what the Anthropic Java SDK calls the class. The SDK's core jar, `anthropic-java-core`, is already on the laptop, and two commands are fast enough to answer the question. `jar tf` lists the jar's entries, so piping it through a case-insensitive `grep` finds classes by a fragment of their name. `javap` then inspects one class by its full name.

```bash
jar tf <anthropic-java-core jar> | grep -i memory
javap -classpath <jar> com.anthropic.models.messages.MemoryTool20250818
```

Replace the placeholders with the jar's path, and swap in any search term or any class under `com.anthropic.models`. The same pair of commands works for unknown builder method names.